At a logistics company, a site reliability engineer named Oluwaseun runs MCP servers behind a load balancer. Connections drop, his team has written its own retry wrapper, and nobody is sure whether messages can arrive out of order. He would like these questions settled in the protocol itself.

The MCP Transports Working Group lists scalability and reliability as in scope. That heading covers transport-level connection management, resource efficiency, multiplexing, load distribution, error handling, reconnection, resumption, and the delivery and ordering guarantees that a transport binding offers. His dropped connections fall under reconnection and resumption, the load balancer under load distribution, and his ordering doubt under binding guarantees.

The group works problem-first, so Oluwaseun begins by creating a core problem statement in the repository at https://github.com/modelcontextprotocol/transports-wg. He can also discuss the topic in `#transports-wg` on the MCP Discord.